**A note to the teammate who owns our type annotations for Claude messages**

You asked which names to change in our signatures now that the Ruby app runs v2 of the Claude SDK and the PHP app runs the release for API version `2026-10-21`. The background is that `MessageParam` stopped being one class and now covers a user, an assistant, and a system class.

For Sorbet, `Anthropic::MessageParam` used as a type rejects instances. Please switch those signatures to `Anthropic::MessageParam::Variants`, which covers the three classes, or `BetaMessageParam::Variants` on beta code paths. `MessageParam::OrHash` no longer exists, though every role class carries an `OrHash` of its own.

RBS has a subtler trap. A value typed `Anthropic::MessageParam` shows neither `role` nor `content`. The alias to use is `Anthropic::Models::message_param`, with `Anthropic::Models::Beta::beta_message_param` as the beta name. Check existing uses of that alias too, because it used to describe the hash form of a message and now means the union of the three classes.

The content type moved to the top level in both languages:

| Language | Old | New |
| --- | --- | --- |
| Ruby | `MessageParam::Content` | `MessageContentParam` |
| Ruby | `BetaMessageParam::Content` | `BetaMessageContentParam` |
| PHP | `MessageParam\Content` | `MessageContentParam` |
| PHP | `BetaMessageParam\Content` | `BetaMessageContentParam` |
| PHPStan | `ContentShape` | `MessageContentParamShape` |

Ruby system messages are the exception to that table. Their content constant is `Anthropic::SystemMessageParam::Content`, or `Anthropic::Beta::BetaSystemMessageParam::Content` in beta. While you are in those files, replace `BetaMessageParam::ClearAt` with `Anthropic::Beta::BetaSystemMessageParam::ClearAt`, since the old constant was removed. References to the Ruby `Role` enum modules can stay exactly as they are.